You can walk away from a Claude Managed Agents session that you are watching in a terminal without ending the agent's work. The session continues after you leave, and its complete history loads the next time you connect. In the terminal view of the ant CLI command `ant beta:sessions connect` (version 1.32.0 or later), the keys for leaving are Ctrl+C, or Ctrl+D provided the input line holds no text.